**Avoiding "not found in marketplace" after a rename or removal**

Claude Code reports `Plugin "<name>" not found in marketplace` to existing users when a maintainer changes a plugin's `name` or deletes its entry from `plugins` without recording the change. To migrate those users, the maintainer lists old names at the top level of `marketplace.json`, pointing each at its new name or at `null` for a plugin that no longer exists. That list is the `renames` map:

```json
{
  "name": "your-marketplace",
  "owner": { "name": "Your Org" },
  "plugins": [
    { "name": "code-formatter", "source": "./plugins/code-formatter" }
  ],
  "renames": {
    "formatter": "code-formatter",
    "legacy-linter": null
  }
}
```